**If our admin enables Auto for my role, am I stuck with whatever model it chooses?**

No. Auto is the model router in the unified Claude experience, in beta for Enterprise plan organizations. After it is turned on for your role or for the whole organization, two things change for you: Auto is listed in the model picker, and it becomes your default selection.

A default is only the starting point. The other models you have access to are still yours to use, and you can select any of them instead of letting Auto choose among Haiku 5.5, Sonnet 5.5, and Opus 5.5.